`analysis_markdown`, the per-trial analysis document produced under the `trial_checklist_condense` prompt in the Clinical Trial Forecast skill, closes with three named sections after its worker-group narratives. First comes "Key facts", which holds 8-15 one-line facts with citations. "Gaps and paper requests" follows it, and "Adjacent findings" is the last of the three.